An organization's cost items and usage items are available through two beta analytics endpoints, GET /v1/organizations/analytics/cost and GET /v1/organizations/analytics/usage. The Anthropic Go SDK, anthropic-sdk-go, returns the former as `*pagination.ReportPageCursor[anthropic.BetaAnalyticsCostItem]` and the latter as `*pagination.ReportPageCursor[anthropic.BetaAnalyticsUsageItem]`. In code, they are reached as `Cost.List` and `Usage.List` on `client.Beta.Organization.Analytics`.

```go
// client is the SDK client and ctx is a context.Context.
// costParams is an anthropic.BetaOrganizationAnalyticsCostListParams value.
costs, err := client.Beta.Organization.Analytics.Cost.List(ctx, costParams)

// usageParams is an anthropic.BetaOrganizationAnalyticsUsageListParams value.
usage, err := client.Beta.Organization.Analytics.Usage.List(ctx, usageParams)
```